A Team or Enterprise organization with its own desktop extension, packaged as an MCP Bundle (.mcpb file), can deploy it to members in Claude Desktop. Two stages are involved: an upload, which lists the extension under Custom team extensions, and a second action, "..." followed by "Add to team", which enables it and places it on the desktop extension allowlist. An Owner starts the upload at Organization settings > Connectors > Desktop with the "Add custom extension" button and picks the file.